**A long report and a shaky train connection**

Ingrid, a mobile app developer, writes three paragraphs into Claude Code's `/feedback` dialog while her train passes through a tunnel. Submitting gives her a message that starts `Couldn't send feedback (request timed out)`. She reaches for her notes app, expecting to retype everything from memory.

Retyping isn't needed, because the dialog keeps her text. When `(request timed out)` or `(couldn't reach the service)` comes straight after `Couldn't send feedback`, the right move in Claude Code is to send the report again. The first attempt wasn't confirmed and counts as not received. If her other requests are failing too, Ingrid should check her network connection. Should the send keep failing, she can file the report at github.com/anthropics/claude-code/issues, leaving out code, transcripts and anything else confidential because those issues are public.